**Self-reported attribution**

Self-reported attribution describes how work ends up under a project or project tag value in Usage and Cost Analytics API reports, a beta capability for Claude Enterprise organizations with access to project tags. The people using claude.ai decide which project they work in, and people also set the tags on that project, such as `cost_code`. Claude performs no check that the work belongs to the chosen project or tag. Plan for this before you charge departments from the reports.